**I live in iTerm2 with `tmux -CC`. I assumed Claude Code's fullscreen mode would be fine since people say it supports tmux, but my wheel does nothing. What am I missing?**

The `-CC` flag is the problem. It starts iTerm2's tmux integration mode, where iTerm2 draws each tmux pane as a native split and tmux doesn't draw to the terminal itself. Claude Code's fullscreen rendering (a research preview) is incompatible with that mode, since the alternate screen buffer and mouse tracking don't function properly in it. The mouse wheel has no effect, and a double-click can corrupt the terminal state.

Don't enable fullscreen rendering in `tmux -CC` sessions; `/tui default` returns you to the classic renderer. Ordinary tmux running inside iTerm2, started without `-CC`, works fine with fullscreen rendering.